**Questions a primary endpoint description should answer**

How, with what, when and by whom is the main outcome measured? A full answer details the procedure and gives the instrument's name, range and clinically meaningful difference; a validated scale also needs its validation reference and domains. Timing follows the Schedule of Activities. The assessor may be a trained investigator, blinded assessor or central reader, or the participant may self-report. Training, quality control, device calibration, source documents and eCRF entry complete the picture. Anthropic's clinical-trial-protocol skill (anthropics/healthcare) sets this checklist for primary endpoint measurement.